Developers on a team that works in cloud development workspaces report that every command Claude tries ends in a `bwrap` error.

In container-based Linux environments, the Code session sandbox in Claude Desktop on Claude for Government can fail to start, which causes that failure. An administrator fixes it on the Config page: open the **Claude Code** section, go to **Advanced settings**, and set **Shell command sandbox** to **Off** at the level covering those members, such as a directory group.

The change is broad. **Off** follows those members to every device they use and also disables the sandbox in their Claude Code command-line sessions. It reaches Code sessions wherever the organization's Claude Code settings do. Their shell commands then run unsandboxed under the permission mode each user selects, and **Allowed network hosts** and **Allowed workspace folders** stop confining what the commands reach or change.